A procurement analyst at a university is writing a comparison of AI vendors. His notes say that Claude connects to 28 outside security products, but a colleague remembers a figure above 100, and he needs to know which number to report.

Both figures come from Anthropic, at different points. The announcement of May 21, 2026 introduced 28 integrations between Claude and security and compliance tools, powered by the Claude Compliance API, an interface that gives security teams programmatic access to Claude conversation content and activity events. An update later added to that announcement said the program had expanded to over 100 security and compliance partner integrations. The analyst should therefore treat 28 as the launch count and over 100 as the updated count. The update points readers to Anthropic's Help Center for the full list of partners.